`forceLoginOrgUUID` is a Claude Code managed setting that restricts claude.ai logins to your organization in the terminal, the VS Code extension, and the Agent SDK. It has two limits. Administrators shouldn't rely on it to restrict the organization for Claude Console logins, and Claude Code doesn't check it for gateway sign-in. Before v2.1.212, only terminal logins applied the key.